An internal tools developer at a bank has two lists of team identifiers. One came from the spend-limits API and its values begin with `rbac_group_`. The other, kept by an administrator, holds plain UUIDs. He was about to write a converter before reporting Claude activity per team.

The converter is unnecessary. On the Get Activity Summaries endpoint (`GET /v1/organizations/analytics/summaries`) in the Claude API's beta organization analytics, the `rbac_group_id` filter, which limits results to an RBAC (role-based access control) group, accepts both forms. It takes the tagged id (`rbac_group_...`), as emitted in responses and by the spend-limits API, or a bare group UUID.

He places either value in the `{id}` position of `filter[]=rbac_group_id:{id}`. The endpoint is available on a Claude Enterprise plan and requires an API key with the `read:analytics` scope.